Lena is writing a typed client library for her university lab's tooling. She has a function that fetches one invitation to the lab's Anthropic organization, and she is unsure what to declare as its return type. Her draft unwraps the first element of a list, copied from another function.

The call behind her function is the Claude API's Get Invite endpoint, `GET /v1/organizations/invites/{invite_id}`. It retrieves one invite by ID and returns an `OrganizationInvite` object, the API's representation of an invite. In the example 200 response, that object is the top-level JSON value, with fields such as `id`, `email`, `role` and `status` directly on it. Lena removes the list handling, names her own type after `OrganizationInvite`, and parses the response body straight into it.